UTC is one of two recommended choices for a Claude Managed Agents (beta) scheduled deployment, an agent started on a cron schedule, when a missed or duplicated execution is unacceptable. The other choice is to keep a local timezone and pick a time outside 1–3 AM. Schedules match wall-clock time literally, so inside that window a nonexistent time on a spring-forward day is not triggered and a doubled time on a fall-back day fires twice.